Where do tool results end up when the Claude Ruby SDK's beta tool runner executes a tool? No hook returns them to the calling code. The runner instead adds them automatically to its message list, where they wait until the following request carries them to Claude. A program that wants to transform the output or add metadata such as `cache_control` edits them during that gap. After `runner.next_message` returns, the results are the final entry of `runner.params[:messages]`.

```ruby
message = runner.next_message
latest = runner.params[:messages].last
```